**How old and how large is a resumed Claude Code session?**

When a Claude Code session (v2.1.251 or later) is resumed or forked and its transcript already includes a response from Claude, a `SessionStart` hook can answer both questions. Age is measured in wall-clock seconds from the transcript's last response, so 90 minutes appears as `5400` in `seconds_since_last_response`. Size is the token count that the first request will send again as its prompt, such as `182340`, found in `context_tokens`.